**Q: I generate our `.claude/approvals.yml` with a script and it keeps growing. How big can it get before Claude Approvals rejects it?**

One policy file can be up to 448 KiB and hold 512 rules and 512 locals. Within a single rule, you get 256 patterns, and `"!"` exclusion items don't count toward that number. Overrides are capped at 16 in a rule and 128 in the whole file. Any list can have at most 1,024 entries.

Text fields have limits too. A rule's `purpose` can run to 1,000 characters, and a condition can have 4,096 characters and eight levels of parentheses. Claude Approvals refuses a file that goes past any one of these limits, so have your script check each of them.